**The acknowledgment reply after a Claude Tag model switch**

The acknowledgment is the message Claude posts in a Slack thread in answer to a request to change models. Its footer, the line naming the model that handled the reply, still shows the previous model, since Claude composes that message before the switch takes effect. The new model first shows up in the footer of the following reply. When the session cannot move to the named model, the acknowledgment says so. This applies to Claude Tag on Team and Enterprise plans.